**Desktop app, Code tab. `CLAUDE_CODE_DISABLE_EXPERIMENTAL_BETAS` is set, yet MCP tools still look deferred. Why?**

The Code tab in the desktop app is an exception to how Claude Code treats that variable. Elsewhere, `CLAUDE_CODE_DISABLE_EXPERIMENTAL_BETAS` keeps tool search off. In the Code tab, when you are the one who set the variable and you're signed in to the app with a Claude account, tool search can remain active. That means MCP tool definitions can still be held back until Claude needs them. To shut tool search off in the Code tab, set `ENABLE_TOOL_SEARCH` to `false` in addition to the first variable.